The matter-workspace skill in the regulatory-legal plugin (anthropics/claude-for-legal) manages separate folders for each client matter, and it lists limits on its own role. It does not run a conflicts check: conflicts are the job of the practitioner or firm, and the intake interview captures what the user declares. Nor does it enforce retention. Closing a matter archives it and does not delete it, and retention policy is out of scope for the skill.